**Q: I used `mock.store` in my mod test and expected to get a store object back so I could assert on what was saved. There's nothing there. Bug?**

That's the intended behavior. In the `claude-code/testing` kit for Claude Code mods, `mock.store` answers your mod's `$.store` from a store that starts with the entries you pass, but the function returns nothing:

```typescript
mock.store(on, { count: 7 })
```

After this line, the mod sees a store that begins with `count` set to `7`, which suits tests that only need starting data. To check what the mod saved, write the two `store` stubs yourself. Stubs are hooks that answer in Claude Code's place, and you register them with the test's `on` argument, naming each call without the `$.` prefix, as in `store.get`.